A researcher asks Claude Code to report each finished test case to another of his sessions on the same machine. After a fast run of updates, the sending session's tool result shows:

```text
Failed to send to api-worker: Too many messages to this session just now: 30 were sent recently and more would be dropped by its rate limit, so this one was not sent. Batch what remains into one message, or wait a little before sending more.
```

The burst of cross-session messages reached what the receiving session's inbox accepts, so Claude Code refused the next send and that message was not delivered. Usually no action is needed, since Claude batches the remaining content into one message or waits before sending more. Because the researcher prompted this burst himself, he should ask Claude to combine what's left into a single message.